# How to create and save a first Word file with the `docx` library

The Resume Generator demo in Anthropic's `claude-agent-sdk-demos` GitHub repository produces a one-page resume as a `.docx` file. It carries a docx skill file, `resume-generator/.claude/skills/docx/docx-js.md`, titled "DOCX Library Tutorial", which teaches how to generate `.docx` files with JavaScript or TypeScript. These steps follow that tutorial.

**Step 1. Read the whole tutorial first.** It asks its reader to go through the entire document before starting, because formatting rules and common pitfalls are spread throughout. It warns that skipping parts "may result in corrupted files or rendering issues."

**Step 2. Check the installation.** The tutorial assumes that `docx` is already installed globally. If it is missing, run:

```bash
npm install -g docx
```

**Step 3. Import the classes you need.** They come from `require('docx')`:

```javascript
const { Document, Packer, Paragraph, TextRun } = require('docx');
```

**Step 4. Build the document, one paragraph per line.** A `Document` holds an array of `sections`, each with its content in `children`. Never put `\n` inside a `TextRun` to break a line; the tutorial marks `new TextRun("Line 1\nLine 2")` as wrong. Give every line its own `Paragraph` instead:

```javascript
const doc = new Document({ sections: [{ children: [
  new Paragraph({ children: [new TextRun("Line 1")] }),
  new Paragraph({ children: [new TextRun("Line 2")] })
] }] });
```

**Step 5. Save it.** `Packer` turns the document into output. Node.js code asks for a buffer and writes it to disk, while browser code asks for a blob and then handles the download:

```javascript
Packer.toBuffer(doc).then(buffer => fs.writeFileSync("doc.docx", buffer)); // Node.js
Packer.toBlob(doc).then(blob => { /* download logic */ }); // Browser
```